**Study cards: Enterprise Frontier Safeguards (EFS) access on Claude Platform**

These cards cover the beta EFS feature, the Claude Console and the Verification Portal at portal.anthropic.com.

**Front:** Developers on staff use Claude for coding help, and nobody else touches it. Which use type?
**Back:** **Internal use**, because only the company's own team uses Claude.

**Front:** Outsiders use a product built on Claude, at no charge and without being able to prompt the model. Which use type?
**Back:** **Customer use**. It depends on people outside the business using the product or service.

**Front:** How fast does a company commit to act on Anthropic's alerts?
**Back:** It responds within 48 hours and reports back within 7 days. The portal can ask for this confirmation before the terms are accepted.

**Front:** Which button proves that an organization has EFS access?
**Back:** **Configure**, shown with **Enterprise Frontier Safeguards** on the Programs page of the Claude Console.

**Front:** The portal's EFS card shows **Apply** for one company and **View** for another. What differs?
**Back:** The first company still needs to apply. The second already applied and waits for the decision.

**Front:** Portal sign-in fails, or nothing explains the missing access. Who helps?
**Back:** The Anthropic account team or Anthropic support.

**Front:** Which setting can an Organization Admin turn off once the terms are accepted?
**Back:** Anthropic Human Review.

**Front:** What permanent effect does turning it off have?
**Back:** On Claude Platform or Claude Models on Google Cloud (Anthropic managed), Access Transparency turns on for that workspace. It records Anthropic personnel access to the data it covers and can't be turned off afterward.